A mobile developer does most of her coding with Claude Code and dislikes jumping to another application each time she needs to check an API or update her team's shared requests. Postman released three integrations for this: a Claude Code plugin, a Claude connector, and a Claude skill. Anthropic's case study on Postman says they bring Postman's API context into developers' agentic workflows.

With them, developers working in Claude Code or Claude.ai can test APIs by running collections, generate idiomatic client code, and keep Postman workspaces in sync with their codebase, all without leaving their preferred environment. These integrations are in addition to Agent Mode, Postman's own AI assistant. CEO Abhinav Asthana said that bringing Postman directly into Claude lets teams move faster "without switching tools or losing context."